**Older Opus advising Sonnet 5.5?**

*Opus is the bigger family, so Opus 4.7 should be able to guide `claude-sonnet-5-5`, right? I also want to print what it says.*

Neither part works. With `claude-sonnet-5-5` as the executor (the request's `model`), the Claude API advisor tool (beta) returns a 400 for Claude Opus 4.8, Opus 4.7, Opus 4.6, Sonnet 5 and Sonnet 4.6 advisors.

Valid choices include `claude-opus-5-5`, `claude-opus-5`, `claude-sonnet-5-6` and `claude-sonnet-5-5`, but every advisor that this executor accepts returns the encrypted `advisor_redacted_result`. You receive `encrypted_content`, which can be replayed on later turns and cannot be read, so printable advice text is never available with Claude Sonnet 5.5 as executor. A plaintext advisor such as Opus 4.8 needs a different executor, for example `claude-sonnet-5`.